**Q: clinical-note-extract schema: which key is mandatory, and what goes in it?**

Only `desc` is required. In the clinical-note-extract skill from Anthropic's anthropics/healthcare repository, `desc` is one line stating what counts as the variable, written in the note's own terms. It is read by the extraction worker, the subagent that handles a single clinical note and pulls out the values. Since the schema has no `type` enum, this line is what tells the worker what to look for. The skill's example includes `"desc": "FEV1 as percent of predicted, post-bronchodilator if both reported"`, which names the measurement and also says which reading to take when a note reports two.